To catch hung connections, a fantasy football lineup optimizer cancels and retries any Claude request whose status line hasn't changed for a while. Hard lineup questions now get cancelled again and again partway through the reasoning.

The watchdog is timing thinking titles, the short status lines that the Messages API streams in beta when `thinking.display` is `"titles"` and the `thinking-display-titles-2026-12-01` beta is sent. Titles can stop before the reasoning ends. A quiet stretch in the titles therefore doesn't mean the request has stalled, and the optimizer should stop using it as a trigger for cancelling.

Users may still want a visible sign of activity after the last title. For that, the developer can add an estimated token count to the same stream and display it beside the most recent title, so progress keeps showing.